Symptom: federation is set up, yet the workload's Claude API calls still authenticate with a static key. Run the CLI command `ant auth status` to see which credential source the Anthropic SDK selected. If the key won, look for it wherever the workload runs, including shell profiles, CI secrets and the container environment, and unset it in each. The SDK ranks that key above the Workload Identity Federation tiers and prefers it silently. The variable to remove is `ANTHROPIC_API_KEY`.